**A memory store survived `terraform destroy`**

A successful `terraform destroy` can leave a memory store behind, along with its remaining documents. This occurs when someone has archived the store, since archiving takes it out of the Anthropic Terraform provider's management. Cleanup happens through the API and requires the store's ID for the delete call. To get that ID, list the memory stores with `include_archived`.